**Q: Claude's response repeats the same XML tag, one JSON object in each. What's the cleanest way to parse all of them in Python?**

Use a list comprehension over every match. The Claude Cookbook recipe "Prompting Claude for JSON mode" (March 3, 2024) asked Claude to put each extra dictionary in separate `<athlete_name>` tags, then parsed the reply text `message` this way:

```python
import json
import re

def extract_between_tags(tag: str, string: str, strip: bool = False) -> list[str]:
    ext_list = re.findall(f"<{tag}>(.+?)</{tag}>", string, re.DOTALL)
    if strip:
        ext_list = [e.strip() for e in ext_list]
    return ext_list

athlete_name_dicts = [json.loads(d) for d in extract_between_tags("athlete_name", message)]
```

Each tagged block goes through `json.loads` separately, so the outcome is a list of dictionaries. The recipe's run on `claude-haiku-4-5` produced five of them, each with `first` and `last` keys.